When a Prefect run has failed, is running late, or is stuck, Claude can help diagnose it through a marketplace plugin that connects to Prefect Cloud. The same connection covers reviewing workspace and worker health, along with searching current Prefect documentation and release notes. All of this happens through read-only hosted tools, and the plugin that supplies them is listed as Prefect.